**Q: How do I read what's happened in a session with the Claude Platform's beta Bedrock API? Is there a streaming option too?**

There are two endpoints for a session's events in the beta Bedrock API, and both use `GET`. List Events lists them, and Stream Events streams them from a path that adds `/stream` after `/events`.

```
GET /anthropic/v1/sessions/{session_id}/events
GET /anthropic/v1/sessions/{session_id}/events/stream
```

Watch the method on the first path: `GET` lists the session's events, while `POST` to that same path is Send Events, which sends events to the session. With either read endpoint, the result of a built-in tool call can be a `user.tool_result` event or an `agent.tool_result` event, so handle both.